**Who remembers what the agent is watching**

Sofia is writing an assistant for a small publishing house that should react to new messages in two particular Slack channels. She assumed the server would be the place that remembers what her assistant watches, so she stored nothing locally.

The Model Context Protocol (MCP) Events extension (SEP-3415, created 2026-10-05, for protocol revision `2026-07-28` and later) puts that responsibility elsewhere: the client owns the canonical list of its subscriptions. Sofia's client should keep that list itself.

A subscription is expressed as `(name, arguments)`, meaning the event type's name plus arguments matching its `inputSchema`. In return the client receives event occurrences of this form:

```
{eventId, name, timestamp, data, cursor}
```

The `cursor` is an opaque, server-defined value that lets the client resume after a disconnect.